**Paid Perplexity users: which Claude models could they pick?**

They could choose between Claude 3 Opus and Claude 3.5 Sonnet, according to Anthropic's customer story about Perplexity. Those two models were aimed at users who required the most advanced reasoning capabilities and wanted top performance. By offering them, Perplexity gave paying users a more premium experience on its answer engine, while the free tier used Claude 3 Haiku. The story distinguished the two paid options by saying Claude 3.5 Sonnet offered intelligence similar to Claude 3 Opus and was 2x faster.